# Troubleshooting: MCP servers still load in Claude Code after disabling MCP

**Symptom.** An administrator disabled MCP in Claude Code by deploying `managed-mcp.json` with an empty server map, but some sessions still have MCP servers.

```json
{
  "mcpServers": {}
}
```

**Cause.** The empty map is the correct way to disable MCP. However, the exclusive control that `managed-mcp.json` imposes has exceptions, and those servers load whether the file lists servers or not. Work out which kind you are seeing.

- **A server from managed settings.** Anything your organization provides through the `managedMcpServers` setting can still load with the file deployed.
- **A server from the host app.** The app that started the session may register in-process servers. The VS Code extension's own server is one case. The desktop app's connectors, and the servers that users add to the desktop app, are others.
- **Claude in Chrome.** This built-in server loads only if an administrator has allowed it alongside the managed set, so check whether that permission was given.
- **Tools from a mod.** Claude Code creates a server when a mod adds tools, and the file leaves that server alone. To block tools from your users' mods, stop user-installed mods from loading.
- **`claude-code-remote`.** On a self-hosted runner, a host for cloud sessions, running Claude Code v2.1.301 or later, this server can still load. It is limited there to its repository tools.

If the file is not empty, the servers defined in it load as well, since that is the fixed set every user receives.